# Troubleshooting: Claude Haiku 4.5 rejected as its own advisor

**What you see.** A Messages API request has `claude-haiku-4-5-20251001` in the top-level `model` field (the executor, which does the work). Its `tools` include the beta advisor tool, type `advisor_20260301`, whose own `model` field names Claude Haiku 4.5 again as the advisor to consult. The API answers with a `400 invalid_request_error` that names the pair.

**Why.** Claude Haiku 4.5 can act as an executor, but it is missing from the advisors that a Claude Haiku 4.5 executor accepts. The general rule is that an advisor must be at least as capable as both the executor and Claude Sonnet 4.6.

**Fix.** Change `model` inside the advisor tool to one of these 17 IDs:

- `claude-haiku-5-5`
- `claude-sonnet-4-6`, `claude-sonnet-5`, `claude-sonnet-5-5`, `claude-sonnet-5-6`
- `claude-opus-4-6`, `claude-opus-4-7`, `claude-opus-4-8`, `claude-opus-5`, `claude-opus-5-5`, `claude-opus-5-6`
- `claude-fable-5`, `claude-fable-5-1`, `claude-fable-5-2`
- `claude-mythos-5`, `claude-mythos-5-1`, `claude-mythos-5-2`

Any `max_uses`, `max_tokens` or caching options on the tool are valid on the Messages API and are not the cause of this error.

**If the corrected request still fails.** A valid pair can be refused for a second reason. Claude Opus 5.6 is a Covered Model, meaning that it needs 30-day data retention unless your organization qualifies to use it with zero data retention. That condition holds when it serves as the advisor, and an organization or workspace that doesn't satisfy it gets a failed request. Switching to `claude-opus-5-5` resolves this case: Claude Opus 5.5 isn't a Covered Model, and it advises the same executors as Claude Opus 5.6, Claude Haiku 4.5 included.